One replacement, `claude-sonnet-5-5`, covers a pair of models that Anthropic retired together on October 28, 2025, after notifying developers on August 13, 2025. These dates hold on Anthropic-operated platforms, the Claude API among them. The pair is the Claude Sonnet 3.5 models. Switching from `claude-3-5-sonnet-20240620` to `claude-3-5-sonnet-20241022` doesn't help, because the later-dated ID was retired on the same day.